**Giving blocked users a link they can click**

An administrator who wants Claude Desktop users to click through to a page after an LLM gateway's spend limit stops them can't do it from the gateway's error text. URLs and email addresses in that text appear as plain characters in the **Billing issue** card, so the message is best kept brief and used to say who can raise the limit. The notice across the top of the app window, configured as `banner`, can carry a clickable HTTPS link through its `linkUrl` setting.